After Claude Code has checked your list of findings with `/claude-security triage`, look for the outcome in a newly created `CLAUDE-SECURITY-<timestamp>/` directory. One file there gives your list back with a verdict added to its findings, and the other is the report itself. The Claude Security plugin's Vulnerability Triage names the annotated list `FINDINGS-TRIAGE.sarif` and the report `FINDINGS-TRIAGE.md`.